Someone with a question about Polish or EU law, whether it concerns tax, inheritance, family matters, labor, real estate, consumer issues, data protection, administrative or civil law, or criminal law and petty offenses, is served by one skill in the Lawtern plugin for Claude. Its name is pytanie-prawne. Lawtern's listing in the Claude marketplace makes clear that such an answer is for information and is not legal advice.